An agency that builds storefront assistants keeps a spreadsheet of which Claude Platform workspace belongs to which merchant. The spreadsheet is out of date, and removing one merchant's record requires knowing every workspace tied to it.

The Admin API, which needs admin access, replaces the spreadsheet. The merchant's record is a user profile with a `uprof_` ID, and a workspace shows its attached profile in the `user_profile_id` field. List your workspaces, read every page of results, and collect those whose `user_profile_id` matches the merchant's ID. Stopping at the first page could miss a workspace, and the API refuses the profile delete with a `400` until all attached workspaces are archived.

If the agency uses Claude Platform on AWS, a single listing may not cover everything. There it needs to list the workspaces in each AWS account and region that it uses.